Learn the calls for one Workload Identity Federation resource in the Anthropic Python SDK and a second one is already familiar. Adding a record uses keyword arguments, browsing records is a `for` loop, and retiring a record means passing its ID positionally and reading `id` and `archived_at` from the reply. Issuers, which register OIDC identity providers, and service accounts, the identities federated tokens act as, both expose this as `create`, `list`, and `archive`. With an `org:admin` OAuth token, the issuer version reads:

```python
import anthropic

client = anthropic.Anthropic()

for issuer in client.organization.federation.issuers.list(limit=20):
    print(f"{issuer.id}: {issuer.name}")

issuer = client.organization.federation.issuers.archive(
    "fdis_01ABCDEFabcdef0123456789XY"
)
print(f"archived_at: {issuer.archived_at}")
```